A university media technician has his lecture-capture script connected to Zoom's control socket, yet no audio arrives. He needs to know which messages he still owes the server.

The Zoom Plugin's RTMS connection reference, part of a partner-built Claude plugin in Anthropic's knowledge-work-plugins repository, lists the handshake that Zoom RTMS expects before it streams media. Every message carries a numeric `msg_type`:

1. On the signaling WebSocket, the client sends a Handshake Request (msg_type 1).
2. The server returns a Handshake Response (msg_type 2) containing the media server URL.
3. The client connects to the media WebSocket or WebSockets.
4. It sends a Media Handshake Request (msg_type 3) for specific media types.
5. The server confirms the subscription with a Media Handshake Response (msg_type 4).
6. The client sends Ready to Receive (msg_type 7).

Media data follows Ready to Receive, so the technician checks his script against every step through msg_type 7.